**`scroll_amount`, `repeat`, `duration` and `depth`: numeric ranges in the browser use tool**

Four numeric inputs in `browser_toolset_20260801`, the Claude API's browser use tool, have stated bounds:

- `scroll_amount` on `scroll`: 1 to 10 wheel notches, default 3.
- `repeat` on `key`: 1 to 100, default 1.
- `duration` on `hold_key` and `wait`: 0 to 30 seconds.
- `depth` on `read_page`: minimum 1, default 15.

Claude is told these limits, but the API does not enforce them. Your executor, the code in your application that carries out each call in its own browser, should check every value before acting.